On Google Cloud (Anthropic managed), the example request that creates an external key config is authorized with a Google access token instead of `$ANTHROPIC_API_KEY`. The Create External Key curl command still sends `Content-Type: application/json` and `anthropic-version: 2026-10-21`, as it does on the Claude API. The token is generated inline by a gcloud command, which makes the header `Authorization: Bearer $(gcloud auth application-default print-access-token)`.